**Does the Workspace dropdown on the Claude Console Members page do anything besides filter the list?**

It also sets the reach of **Remove member**. On the Members page (`platform.claude.com/settings/members`), selecting a specific workspace in the **Workspace** dropdown means **Remove member** takes the person out of that workspace. When the dropdown shows **All**, the same action removes the person from your organization.

So read the dropdown before touching anything else. To drop someone from one workspace, select that workspace, go to the end of the member's row, open the **More actions** menu (three dots), choose **Remove member**, and click **Remove** to confirm. Organization admins and billing members can't be removed from workspaces while they hold those organization roles.